So that a reconfigure builds on what a plant already saved, Claude first looks for an existing profile at `profile_path` and existing rates at `rates_path`, after completing the `setup_page_first` step. These come from running the shared setup script in the task's own folder; changing directory into the plugin is not allowed.

```
python3 -I <this skill's folder>/../../shared/scripts/plant_setup.py find
```

This command opens the workflow of `onboarding`, the setup skill in Claude for Manufacturing.